An analyst who wants a short equity research earnings preview on a single company, delivered as one self-contained HTML file of about 4-5 printed pages, can find a skill for that in Anthropic's `anthropics/financial-services` repository on GitHub. It draws on four inputs: recent news, valuation, the company's competitors and its latest earnings transcript. The skill ships with the partner-built S&P Global plugin, sits in the folder `plugins/partner-built/spglobal/skills/earnings-preview-beta`, and is named `earnings-preview-single`.